An on-call operator used to get "bad login" alerts from an agent worker whose real trouble was a disk with no space left. His alert rule fired on authentication failures, and he wasted time checking credentials. After an upgrade, those alerts went quiet even when the disk filled again.

The worker runs the TypeScript Claude Agent SDK, and version 0.3.301 changed the error for this one case: a full disk that keeps the login from being refreshed.

| Field | Before 0.3.301 | In 0.3.301 |
|---|---|---|
| `error` | `authentication_failed` | `invalid_request` |
| `api_error_status` | 401 | `null` |

A rule matching `authentication_failed` or status 401 no longer catches the full-disk failure. He should update his monitoring to expect `invalid_request` with a `null` status for that situation, and check disk space when that pair appears.